A craft brewery's batch planner marks a planning job finished only when a notification says so. One job has shown "in progress" for two days, and the logs contain no error and no missed-message warning.

That silence is expected from Claude Managed Agents webhooks (beta). They are not a durable log. When the last of up to three delivery attempts fails, Anthropic drops the event. It isn't queued for later, and nothing signals that it was lost.

An application that must observe every state transition reconciles through the API by listing or fetching the resource. With the Python SDK, the planner can periodically re-read each session that it still considers open:

```python
for session_id in open_session_ids:
    session = client.beta.sessions.retrieve(session_id)
    update_job(session)
```

Here `open_session_ids` and `update_job` belong to the brewery's own code.